**`workspace_id` and `channel_id` for the Claude Tag API**

`workspace_id` and `channel_id` are the IDs that Slack uses, and the Claude Tag API (beta, Claude Enterprise plan) needs both to set up a channel for Claude. Open Slack in a browser and read them from the channel's address. In `https://app.slack.com/client/T01ABCD2EFG/C05HJKL6MNP`, the workspace ID is `T01ABCD2EFG` and the channel ID is `C05HJKL6MNP`. If the first ID starts with `E`, open Slack with the workspace's own URL to see the one that starts with `T`.